**Q: I assumed the Compliance API Activity Feed logs every moment a Security posture attestation starts or stops applying. Can I rebuild the full timeline from it?**

Actions by people are covered, but automatic endings are not guaranteed. For Security posture, the claude.ai page that compares your settings with Anthropic's recommended controls, the Activity Feed tells you what changed, when, and who changed it. It records an activity, also called an event, whenever someone attests to a control, changes an attestation, or clears one. An attestation is a person's recorded statement about a control.

Attestations can also end by themselves, for example when the `review_date` arrives. The feed records those endings only sometimes, so the lack of an ending event does not prove that an attestation still applies.